Paying more per task can occasionally buy a shorter wait on Claude Platform. Total time in an agent loop depends partly on how many turns the work takes, and cutting turns can end the task earlier. One way to get that cut is model selection in the upward direction: a larger, more capable Claude model, which on some tasks needs fewer turns. Its extra spend per task has to fit within the cost limit, so the team tracks dollars along with seconds when testing it.